**Which interface and trait does a PHP class need so that Claude's reply comes back as an instance of it? Full namespaces, please.**

For structured outputs in the Claude PHP SDK, implement `Anthropic\Lib\Contracts\StructuredOutputModel` and use `Anthropic\Lib\Concerns\StructuredOutputModelTrait`. Pass the class name to `$client->messages->create()` under `outputConfig`. The SDK reads the class's PHP 8 property types, derives a JSON schema from them, and transforms it.

```php
use Anthropic\Lib\Concerns\StructuredOutputModelTrait;
use Anthropic\Lib\Contracts\StructuredOutputModel;

class Review implements StructuredOutputModel
{
    use StructuredOutputModelTrait;

    public string $product;
    public bool $recommended;
}

$client = new Client();

$message = $client->messages->create(
    maxTokens: 1024,
    messages: [
        ['role' => 'user', 'content' => 'Extract: the kettle is great, would buy again.'],
    ],
    model: 'claude-opus-5-6',
    outputConfig: ['format' => Review::class],
);
```

`$message->parsedOutput()` returns a `Review` on success, or `null` (or an error array) if parsing fails, so test it with `instanceof`.